**I've uploaded a PDF to Claude's Files API and have a Python list of questions. How should the loop look?**

Make one Messages API call per question. Each request contains a single user message with two blocks: the question as text, and a document block that points at the stored file.

```python
for question in questions:
    response = client.messages.create(
        model="claude-opus-5-6",
        max_tokens=16000,
        messages=[{
            "role": "user",
            "content": [
                {"type": "text", "text": question},
                {"type": "document", "source": {"type": "file", "file_id": uploaded.id}},
            ],
        }],
    )
```

The upload stays outside the loop, and `uploaded.id`, from your `client.files.upload(...)` result, is reused on every pass. The PDF's content is billed as input tokens in the messages that use it. `client.files` needs SDK 0.124.0 or later and no beta header. The Files API isn't available on Amazon Bedrock or Google Vertex AI.